Barcode Generator, a plugin on the Claude marketplace for making barcodes, QR codes and printable labels, is made up of two components. One is Pagespool for Zint, which connects to api.pagespool.com. The other shares the plugin's name in lowercase, barcode-generator, and is meant for use when someone needs a barcode, a QR code or a sheet of barcode labels to print. Both are listed under the plugin's "What's included" heading.